**The live feed in the Chat SDK quickstart**

The live feed is the part of the Chat SDK quickstart that displays the agent's tool calls. It updates while the research analyst's reply streams into the browser chat, so the answer and the tool activity are visible at the same time. The app is built with Vercel's Chat SDK on Claude Managed Agents (beta), and a persistent session for each conversation streams the reply.